Two teammates at a parking-app company each added a line to the header list for Claude's access to a payments-report service. One wrote `X-Lot-Key`, the other `x-lot-key`, and someone also added `Keep-Alive`.

Neither edit is allowed in a `bearer` credential, the Claude Tag Bundle credential type that adds HTTP headers to Claude's request. The Claude Tag API (beta, Claude Enterprise organizations only) ignores case in header names, so the two spellings count as one name repeated, and a credential can't repeat a name. `Keep-Alive` is on the list of headers that this type can't set. The full list is `Connection`, `Content-Length`, `Host`, `Keep-Alive`, `TE`, `Trailer`, `Transfer-Encoding`, `Upgrade`, and any header that starts with `Proxy-`.

The team keeps one entry for the lot key, drops `Keep-Alive`, and compares lowercased names in their script before sending `headers`.